**Q: My cleanup step uses `rm -rf "$(cat target.txt)"`, and Claude Code's safety check catches it. Can I disable just that check without losing the rest?**

Yes. Claude Code has a critical-path check for a recursive `rm` whose target is entirely the output of a command substitution, and `rm -rf "$(cat target.txt)"` is exactly that form. Setting `CLAUDE_CODE_DISABLE_SUBSTITUTION_RM_PROMPT` to `1` turns off this one check, while the other critical-path checks keep running.

Set it in the environment that launches Claude Code:

```bash
export CLAUDE_CODE_DISABLE_SUBSTITUTION_RM_PROMPT=1
claude
```

A copy delivered through a settings `env` block is ignored. The variable requires Claude Code v2.1.281 or later.